**Our Claude Enterprise dashboards run fine on `usage_report` and `cost_report`. What would switching actually buy us?**

The beta Usage and Cost Analytics API (`/v1/organizations/analytics/usage` and `/v1/organizations/analytics/cost`) is worth the move if you want any of these:

- **Completeness:** all groups in each time bucket, where the legacy reports stop at the top 100 per bucket.
- **Identity breakdowns:** `actor` or `actor_type` (who made the request) combined with other dimensions, for usage and for cost.
- **Ordering:** rows ranked over the entire range by a metric you pick, or sorted by time bucket.
- **Reuse:** a single integration that works for Claude Console organizations as well.
- **Projects:** usage and cost per claude.ai project and project tag, provided your organization has access to project tags.

The legacy reports remain supported if none of these applies.